Reviewing a teammate's pull request, Chiara finds event callbacks for their Claude agent that return made-up dictionaries such as `{"ok": True}`. She wants to know which shapes a callback is supposed to return.

In the Python Agent SDK (`claude-agent-sdk`), these callbacks are hooks, and their return values have one union type:

```python
HookJSONOutput = AsyncHookJSONOutput | SyncHookJSONOutput
```

`SyncHookJSONOutput` is the synchronous form. It has control fields (`continue_`, `suppressOutput`, `stopReason`), decision fields (`decision`, `systemMessage`, `reason`) and an optional `hookSpecificOutput` for event-specific data. All of these are optional, so an empty `{}` fits the type. `AsyncHookJSONOutput` defers hook execution: it sets `async_` to `True` and may add `asyncTimeout` in milliseconds. Neither type has an `ok` key, so Chiara asks her teammate to return `{}` when a hook has nothing to say and to use the defined fields otherwise.